The attachments list for a project is how the Claude Compliance API lets you confirm whether a text project document (`claude_proj_doc_...`) survives after a 404:

```text
GET /v1/compliance/apps/projects/{project_id}/attachments
```

The call returns the project's current attachments. Search the result for the document whose request failed; if it is missing from the list, the document was deleted.